**The lifecycle of a workflow run in Claude Managed Agents**

Claude Managed Agents (beta, header `managed-agents-2026-04-01`) reports workflow runs through a family of events prefixed `workflow_run.`. They show up on the session's stream only if the agent behind that session has dynamic workflows turned on. The family has seven members: `workflow_run.created`, `workflow_run.status_running`, `workflow_run.status_idle`, `workflow_run.status_ended`, `workflow_run.error`, `workflow_run.phase_started` and `workflow_run.phase_ended`. Every one of them has a `workflow_run_id` field, spelled `workflowRunId` in Java, `workflowRunID` in PHP, and `WorkflowRunID` in C# and Go.

A run is announced by `workflow_run.created`. Besides the ID, this event holds the run's `name`, its `description`, and `phases`, which lists the phases declared for the run. A status event comes afterward, although an interrupt can mean that none arrives.

Creation and starting are separate moments. `workflow_run.status_running` marks the start, and some time can pass between the two events. The same event is sent again when a run that paused at the budget resumes. A resume that follows an interrupt is less predictable, because it might not produce the event. A run can also be idle from the outset, in which case `workflow_run.status_idle` might come first.

Idle means paused. `workflow_run.status_idle` is sent when the run pauses, the session's budget being one cause, but a pause caused by an interrupt might go unannounced. The end of a run is marked by `workflow_run.status_ended`, which has a `result` object. The `type` inside `result` says how the run ended.